A junior marketer at a skincare brand is reviewing video prompts that a colleague drafted. She has been asked to strike the lines that tend to misfire, and she assumes that a line telling the camera to stay still is harmless.

That line goes too. The first-frame reference in the QuickDesign skill, part of the anthropics/claude-plugins-community repository, lists camera-motion phrasings to avoid in segment prompts for Seedance R2V (reference-to-video):

- "The camera slowly zooms in toward her face throughout the shot"
- "Slow push-in motion"
- "The camera pulls back gradually"
- "Static camera holding the position steady"

The reference counts a static hold as camera direction along with zooms and pull-backs. It says that such direction gets ignored, gets randomized, or adds prompt noise. The marketer removes these lines and keeps a still description of the starting framing in their place, such as "Medium shot framing chest-up".